**Q: I'm fairly new to administering Claude Enterprise. My understanding is that once US-only inference is on, everything stays in the US: stored data, connectors, our API calls, all of it. Have I got that right?**

No, the setting is narrower than that. With US-only inference turned on in Claude Enterprise, inference, meaning the model's work of processing a request and generating a reply, runs on US servers across every Claude app. Three things fall outside it. The setting doesn't control where data is stored. It also doesn't control where connectors process data. And the Claude API isn't covered, so the setting doesn't apply to your API calls.